Voice mode, the spoken conversation feature of the Claude apps, can stop responding in the middle of use. Check first whether you have hit your usage limits, since voice conversations count toward the regular limits of your subscription plan. You can also exit voice mode and then enter it again. The remaining step is to verify that your internet connection is stable.